Purely synchronous programs also have raw-response edits to make when upgrading the `anthropic` Python SDK from 0.x to 1.x. The body of a `.with_raw_response` result used to be available through properties, and 1.x turns that access into method calls on the sync client as well as the async one. Where a sync program read `.text`, it now calls `.text()`; where it read `.content`, it now calls `.read()`.

```python
r = client.messages.with_raw_response.create(...)  # sync client

print(r.text())   # was r.text
body = r.read()   # was r.content
```

With an async client the equivalents are `await r.text()` and `await r.read()`.